A camping-gear rental business launched a packing-list agent last week, and the owner asks which runs cost the most and whether any went wrong. The developer's first thought is to build a small admin dashboard.

For debugging, Claude Managed Agents already has a no-code tool: the Console session viewer. Open the Console sidebar, choose **Managed Agents**, then **Sessions**. It starts on a session list showing ID, name, status, agent, tokens in/out and cost. The list can be filtered by status or by created, which narrows it to last week's runs, and it can be searched by ID when a specific session is known.

Access is limited to Developers and Admins, so the owner can open it only with one of those roles. It is the place to look before writing code that parses the event stream.